Eleven separate notebooks were in the first design of a beekeeping advisor: one for each apiary the agent looks after, all available in every conversation. The Go developer also assumed that running sandboxes on the cooperative's own server would need a special way of hooking the notebooks up.

In Claude Managed Agents (beta on the Claude API), each notebook maps to a memory store, a collection of memories that the agent works on as files. A single session accepts up to 8 of them, so eleven in one session is over the limit. She can merge some notebooks, or give each session only the ones it needs.

No special hookup exists for self-hosting. Stores are listed when the session is created, in the `resources` field, which the Go and C# SDKs spell `Resources`. A session on a self-hosted environment attaches them exactly as a session on a cloud environment does.